# A 401 in Claude Code that the gateway wrote

Some 401 errors in Claude Code aren't worded by Anthropic, and `/login` has no effect on them. With an LLM gateway handling requests, whatever follows `401` in the API error is the gateway's own text. Recovery means fixing the credential the gateway requires instead of signing in to Claude again. To tell whether this case applies, check whether the `ANTHROPIC_BASE_URL` environment variable points at a gateway.